Two kinds of update to a Claude Tag Bundle credential need the secret to be included. The first lets the credential match a request that it did not match earlier. The second changes a setting inside `auth`, which describes how the credential authenticates to the outside service. If either update omits the secret, the beta API responds with status 400 and puts `credential_auth_required` in `error.details.error_code`.